# Review notes on a rollout plan for a Claude plugin and skill

A colleague on a Claude Enterprise plan drafted a plan for handing out a plugin with two skills and a connector, plus one standalone skill. These comments correct three assumptions in the draft.

**Draft: "Once I share the plugin, the team will use my connector login."**
A share doesn't carry the author's connector sign-ins. Every recipient has to add or connect the plugin's connectors with their own account, so the plan should include that step for each person. The plugin will also arrive turned off, since on Enterprise that applies to a plugin with more than one skill or with connectors.

**Draft: "The standalone skill will be on for everyone automatically."**
It can arrive on, but only under conditions. On Enterprise, a skill shared on its own can come turned on for a person you name, even if your list shows the skill as a plugin. The organization must have security scanning on, and the skill's scan must pass without a warning. In that case the recipient's notice states that the skill is on, and the recipient can still turn it off.

**Draft: "Later I'll use Share to open the plugin to the public."**
**Share** stops at the edge of the organization. For an audience wider than that, put the plugin in a Git repository as a folder. From there, distribute it through your own marketplace or through the directory.